Changing the `model` field never fails the Claude API's prefix check (the test that the conversation before a thinking block is unchanged) by itself. Trouble starts with what the harness does around the change. Ask whether thinking blocks were removed or the history rebuilt, whether the `system` prompt or tools were re-rendered and stayed that way afterward, and whether the new model accepts the request's shape. Those questions cover the three harness bugs that a model switch can trigger.